**`agents/issue-fixer/` and `agents/setup.sh`**

`agents/issue-fixer/` is the directory in the Sentry autofix quickstart for Claude Managed Agents that holds three definitions: the agent, the environment and the vault. The `ant apply` command keeps them in sync. Next to it, `agents/setup.sh` performs the setup in order:

```bash
ant apply
npm run sentry-login   # only if the vault has no Sentry credential
```

The login step is conditional. When the vault, Anthropic's store for the Sentry access and refresh tokens, already has a Sentry credential, the script does not run it.